**New to the Anthropic Terraform provider here. What can I set when I attach a memory store to a deployment, and can it be any store?**

A deployment, managed by the `anthropic_beta_deployment` resource, binds an agent to what it needs to run autonomously. Its `resources.memory_store` block has three attributes, all listed as optional: `access`, the mode in which the store is mounted; `instructions`, guidance for the agent on using that store; and `memory_store_id`, which identifies the store.

It cannot be just any store. The ID has the form `memstore_...`, and the store it names must belong to the caller's organization and workspace. A memory store from a different workspace does not meet that requirement.